The `scope` field of an Okta `client_credentials` request must name a scope granted to the service app, or Okta rejects the request. For Claude API Workload Identity Federation, an example value appears in the request data like this:

```python
"grant_type": "client_credentials",
"scope": "anthropic.access",
```

Two items on the custom authorization server back that value. The scope has to exist there, and an access policy there needs at least one rule that allows the service app to request it.